**Q: Our identity provider is moving to a new URL. If I change that URL on our federation issuer in the Claude API, does it affect only token matching, or also where the signing keys come from?**

It can affect both. In the beta Update Federation Issuer endpoint (`POST /v1/organizations/federation_issuers/{federation_issuer_id}`), the `issuer_url` body parameter replaces the value that the JWT `iss` claim is matched against. It must be at least 1 character long, and the match is exact.

For a discovery-mode issuer that has no `discovery_base`, `issuer_url` is also the address from which Anthropic fetches the OIDC discovery document and signing keys. Changing it on such an issuer repoints the JWKS source as well. A change to a well-known shared platform is rejected while any live rule under the issuer would not constrain tenant identity.